**I've just started poking around Anthropic's oncall-kit. What sections does one of its triage reference files have, and what does "provenance" mean in the table?**

A triage reference in Anthropic's oncall-kit has five parts: Symptoms, First checks, Correlation table, Known causes and Escalation. Every row of the correlation table carries provenance, a note of where the pattern came from. In the kit's fictional runner-infra example, that note gives the number of times the pattern was seen and the incident IDs behind it, for instance *(seen 2×: INC-108, INC-122)*. A row can also be flagged as unverified, as the example does with *(seen 1×, unverified: INC-125)*. Those incident IDs are invented for the example.